A ride-sharing startup has a chat command that engineers type when they want the login code checked. The Ruby handler already holds a Claude Managed Agents session, meaning one run of a stored agent, but the developer doesn't know how to tell it what to do.

Instructions reach a session as events. `client.beta.sessions.events.send_` takes the session ID as its first argument and an `events:` array. A user turn in that array is a hash with `type: "user.message"` and a `content` array of blocks:

```ruby
client.beta.sessions.events.send_(
  session.id,
  events: [{
    type: "user.message",
    content: [{type: "text", text: "Review the auth module"}]
  }]
)
```

The method is spelled `send_`, with a trailing underscore, so that it doesn't shadow `Kernel#send`. If the handler also streams the reply, it should open that stream before this call, since a stream carries only events that occur after it opens.